**Q: I'm new to all this and trying to picture a normal day using it. What would I actually ask Claude to do once Cotality's MCP server is connected?**

Cotality's listing in the Claude marketplace offers three examples. The first is looking up ownership and property characteristics for specific addresses. The second is pulling climate risk scores for a portfolio, meaning a group of properties instead of a single one. The third is checking home price trends and forecasts for a given market. Cotality's point is that all three can be done inside Claude. These are presented as examples, and the listing says there is a lot more to accomplish with the server than these cases alone.